"Does the renewal job need its own API login?" asks a developer at a ferry operator, whose sailing-schedule assistant uses a tunnel to an internal MCP server. She has been copying identity tokens into the container that refreshes the proxy's certificate, assuming it must report to Anthropic.

It does not. With MCP tunnels on Claude Platform, a research preview, certificate renewal is handled by `setup renew-cert`, and that subcommand makes no API calls. It takes the certificate authority (CA) that is already stored and uses it to sign a new server certificate, the one that the tunnel proxy presents.

```bash
docker compose run --rm setup renew-cert --output dir:/path
```

The subcommand that talks to the API is `setup init`, which authenticates through Workload Identity Federation to register the CA and retrieve the tunnel token. For renewal, she supplies `--output`, which is mandatory outside a Kubernetes pod.